`verifySignature`, in the Zoom plugin's webhook server example from anthropics/knowledge-work-plugins, checks that a request came from Zoom. It reads the `x-zm-signature` and `x-zm-request-timestamp` headers and returns false if either is absent. Otherwise it builds a `v0:` message from the timestamp and the stringified body, hashes it with HMAC-SHA256 and the webhook secret, prefixes the hex digest with `v0=`, and compares that with the signature header.

```javascript
function verifySignature(req) {
  const signature = req.headers['x-zm-signature'];
  const timestamp = req.headers['x-zm-request-timestamp'];

  if (!signature || !timestamp) {
    return false;
  }

  const message = `v0:${timestamp}:${JSON.stringify(req.body)}`;

  const hashForVerify = crypto
    .createHmac('sha256', WEBHOOK_SECRET_TOKEN)
    .update(message)
    .digest('hex');

  const computedSignature = `v0=${hashForVerify}`;

  return signature === computedSignature;
}
```